More than 3 assumptions scored 4-5 on a risk scale of 1 to 5 means a project should be simplified or its approach changed, under the problem selection workflow of Anthropic's Bio-Research plugin. A second trigger is having risk-5 assumptions that lie more than 2 years out, which calls for reframing the problem. Either finding sends the researcher back to ideation in Skill 1. These are the two red flags from Skill 2, risk assessment, in the scientific-problem-selection skill's Skill 9 Meta-Framework.